**Q: Is signing in with Claude stable enough to build our connector's production sign-up on? Which terms cover it?**

Treat it as prerelease software. Signing in with Claude is a Beta Service, and it might not be suitable for production use. Its endpoints, parameters and behavior can all change during the beta, so code on your authorization server that works today may need updates later.

As for terms, it is provided under your agreement with Anthropic, such as the Commercial Terms of Service (https://www.anthropic.com/legal/commercial-terms), and under the Service Specific Terms (https://www.anthropic.com/legal/service-specific-terms). Weigh the beta status before you let new users depend on a Claude account to sign up through your connector.